**A test stub stops finding the key after an SDK upgrade**

Picture a test stub that checks each outgoing Claude API request for an `X-Api-Key` header. After the Anthropic SDK is upgraded for API version `2026-10-21`, that check finds nothing, since the key has moved. A log filter or middleware written around the old header name has the same gap, and so does an external proxy or gateway that reads or sets it, whether the caller is an SDK or the `ant` CLI. Update your own code to the new header. For a proxy, either configure the client to put the key in `X-Api-Key` yourself or teach the proxy to use `Authorization: Bearer <key>`.